**Q: Which Microsoft apps does Claude work in?**

Claude for Microsoft 365 covers four of them: Excel, PowerPoint, Word and Outlook. In each app, Claude appears as a sidebar, and each has its own name: Claude for Excel, Claude for PowerPoint, Claude for Word and Claude for Outlook. Choose Claude for Microsoft 365 when you want edits made in place, such as revising the Word document you have open or restructuring a deck within PowerPoint. Its other main strength is carrying context across documents.